Moving end-customer traffic from the Claude API to Amazon Bedrock changes where attribution is sent. The header `anthropic-user-profile-id` gives way to the request body, which is where Bedrock takes the value. Running work in a Claude Managed Agents session has a different consequence, as sessions disregard the value altogether. The value in both cases is the user profile ID, the `uprof_` identifier created for each end customer.